**`paused_reason` and auto-pause on Managed Agents deployments**

`paused_reason` is set on a Claude Managed Agents deployment when a permanent failure pauses it automatically. According to the Sentry triage quickstart in `anthropics/claude-quickstarts`, `vault_not_found_error`, `agent_archived_error` and `environment_archived_error` have this effect, so a misconfigured deployment doesn't keep failing on schedule indefinitely. Transient failures, such as rate limits and backend errors, leave it unpaused. Each trigger writes a deployment run record, which carries `error.type` when no session was produced. The quickstart's `runs.py` lists both kinds of failure.